# Decision Guide: Which Part of the Data Engineering Plugin Fits the Task

The Data Engineering plugin in the Claude plugin marketplace covers several distinct jobs around data warehouses and Apache Airflow, where a pipeline is defined as a DAG (directed acyclic graph). This guide matches common situations to the capability that addresses each.

**Existing pipelines were written for Airflow 2.x and need to move to 3.x.** Use the plugin's dedicated upgrade assistance for that migration. The marketplace listing gives the example request "Help me migrate this DAG from Airflow 2 to 3".

**A dbt project needs to be brought into Airflow.** The plugin does this with Astronomer Cosmos. More than one execution mode and more than one parsing strategy are supported.

**The work calls for Airflow's REST API.** The plugin ships with an MCP (Model Context Protocol) server that provides full access to that API.

**Someone has a business question that the warehouse can answer.** Ask it in natural language, and the plugin queries the data warehouse.

**A table's contents or currency are in doubt.** The plugin profiles tables and checks data freshness.

**It is unclear where data comes from or what depends on it.** Lineage tracing follows data across pipelines, either upstream toward its sources or downstream toward what consumes it.

The first three situations concern Airflow: upgrading pipelines, adding dbt to it and reaching its API. The last three concern the data itself, and they can be combined, for example by profiling a table and then tracing its upstream lineage.